On a board game rules helper, the developer added a first line to each rulebook saying which edition it covered. That note is background, yet placed among the rules it became a passage that could be quoted as evidence.

The Claude Messages API offers a separate place for it. With citations, which tie claims to source passages, a custom content document (a list of text blocks the developer supplies) can carry `title` and `context` next to `source` and `citations`. The `context` field holds information about the document that Claude will not cite from.

```json
{
  "type": "document",
  "source": {
    "type": "content",
    "content": [{"type": "text", "text": "Each player draws five cards."}]
  },
  "title": "Core Rules",
  "context": "Second edition rulebook",
  "citations": {"enabled": true}
}
```

Here the rule stays citable, `title` names the document, and the edition note sits in `context`.